The CLAUDE.md file of Anthropic's single agent loop kit, which holds Claude's instructions for working in that repository, sets a procedure for people who want to try the kit. Claude is to follow `examples/support-desk/RUNBOOK.md`. During the audit, in which verdicts on the example's subagents are to be reached from the code and traces, three locations must stay unopened:

```
examples/support-desk/ANSWER-KEY.md
examples/support-desk/single_loop/
examples/support-desk/example-run/
```

The stated reason is that these give away the verdicts the audit is supposed to reach.